**Is there a worked example of using Claude to sort support tickets into categories? I want something with real accuracy numbers, not just a single prompt.**

Yes. The Claude Cookbook has a guide called "Classification with Claude", written by Garvan Doyle and published on May 19, 2024. It builds a classifier that assigns insurance support tickets to one of 10 categories, in Python with the `anthropic` package and the model set to `claude-haiku-5-5`.

The guide improves accuracy progressively, from 70% to 95%+, by combining three techniques:

- Prompt engineering, which means designing the structure and format of the classification prompt.
- Retrieval-augmented generation (RAG), which adds relevant labeled examples to the prompt.
- Chain-of-thought reasoning.

Those accuracy figures describe the guide's own insurance ticket task, whose data and labels were synthetically generated.